A podcast host stitches together four generated segments of a trailer and finds that the same on-screen person speaks in four different voices. The QuickDesign skill, from the quickdesign plugin in anthropics/claude-plugins-community, explains why this happens with Seedance 2.0 Reference-to-Video. Native audio is on by default, and each segment generates a fresh voice character unless the `--reference-audio` flag locks it to a prior segment. For multi-segment videos the skill says to always lock the voice: extract the audio from segment 1 and pass it to the later segments.

```
--reference-audio <url|path>
```

The model reads the first audio reference under the label `@Audio1`. Mentioning `@Audio1` in the prompt is optional, for when the host wants the link to be explicit. With segment 1's audio as the reference, the later segments carry on its voice character.